Adding a domain blocklist in `web_tools.blocked_domains` to a self-hosted Claude Managed Agents server has a side effect: agents gain the `web_search` and `web_fetch` tools, unless the on/off setting has been given an explicit value. This happens because setting any other `web_tools` key turns that setting's default from `false` to `true`. The on/off setting is `web_tools.enabled`, with the environment variable `CMA_WEB_TOOLS__ENABLED`, and it governs whether agents can use those tools at all.